# Decision Guide: Should This Claude API Prompt Use Extended Thinking?

Extended thinking gives Claude room to work through a complex problem before writing its final response, and the developer can read that working, much like looking at the model's scratch paper. Whether a given prompt should use it is a question for prompt evaluations, meaning the tests that measure how accurately a prompt performs.

**Question 1: Has the prompt been evaluated without thinking?** If not, do that first. Standard prompting is the starting point.

**Question 2: Does accuracy meet the requirements?** If it does, leave extended thinking off.

**Question 3: Has the prompt been thoroughly optimized?** If accuracy falls short and the prompt still has room to improve, optimize it and run the evaluation again.

**Question 4: Is accuracy still too low after optimization?** This is the point at which to consider enabling extended thinking.

The order matters because each gain comes with a price:

| What extended thinking offers | What it costs |
|---|---|
| Better reasoning on complex tasks | Higher spending, because thinking tokens are paid for |
| Increased accuracy on difficult problems | Increased latency, because thinking takes time |
| Transparency into Claude's thought process | More complex response handling in application code |

Consider two prompts in the same application. The first passes its evaluation after a rewrite, so it can stay on standard prompting and avoid the added cost and delay. The second involves difficult reasoning and keeps missing its accuracy target after careful optimization, which makes it the candidate for extended thinking.